After a trade conference ends, the organizers publish the questions attendees submitted through the event app. A developer sends them to the Claude API in groups and worries about two things: that some questions get passed over, and that the prompt's one-item format sample suggests a single answer is expected.

Anthropic's batch content moderation prompt, written in Python and sent to `claude-haiku-4-5-20251001`, ends with an "Important Notes" list that addresses both concerns:

```
Important Notes:
- Remember to analyze every message for a violation.
- Select any number of violations that reasonably apply.
- Do not include markdown formatting or code fences in your response.
```

The first note reminds Claude to examine each message in the batch. The second lets it report any number of violations that reasonably apply. These lines come after the JSON format that defines the `"violations"` array.